**My script stored a Claude Tag credential ID that worked last week, and now it gets a 404. I thought those IDs never changed. Nobody admits to deleting anything.**

They can change, depending on where the secret was replaced. An update made through the Claude Tag API (beta, Claude Enterprise only) keeps the Bundle credential's ID. When a person replaces the secret in claude.ai, the credential receives a new ID and the old one returns `404`, so check whether that happened. List the Bundle's credentials in Python to find the current ID:

```python
import anthropic

client = anthropic.Anthropic()

credentials = client.beta.organization.claude_tag.bundles.credentials.list(
    "capp_011CZkZjLP1cWxj5EtMmdgbq"
)

for credential in credentials:
    print(credential.id, credential.display_name)
```